**Q: Does Claude Code's self-hosted Agent Proxy work with any secret manager? And I assume revoking a secret there takes effect instantly?**

The proxy reads two managers itself: AWS Secrets Manager on AWS, and Google Cloud Secret Manager on Google Cloud. For any other secret manager, write a root script that copies each secret into a file, and name that file with `file:` in the proxy's secrets file.

Revocation isn't instant. The proxy reuses each value from either cloud manager for 5 minutes. On AWS, a rotated or revoked value can stay in use for up to 5 minutes. On Google Cloud, a new version behind the `latest` alias takes effect within 5 minutes, and a disabled version stops being used within 5 minutes.